The quality checks for Step 2 (Protocol Foundation) of the clinical-trial-protocol skill, in the anthropics/healthcare repository, begin with the title page. Before finalizing, Claude is told to verify that the page includes all required elements: a metadata table, the protocol ID, a confidentiality statement, sponsor information, the title, regulatory IDs and a footer. The next check confirms that all six sections, 1 through 6, appear after the title page.